**Q: Our real MCP server ships next month. Is there a Python stand-in for testing a Claude Platform MCP tunnel now?**

There is a minimal sample for MCP tunnels (research preview). Save it as `mcp-tunnel/hello_server.py`:

```python
from mcp.server import MCPServer

mcp = MCPServer("hello-server")


@mcp.tool()
def hello(name: str = "world") -> str:
    """Say hello to someone."""
    return f"Hello, {name}!"


if __name__ == "__main__":
    mcp.run(transport="streamable-http", host="0.0.0.0", port=9000, stateless_http=True)
```

It exposes one tool, `hello`, on port 9000. Append it under `services:` in `docker-compose.yaml`:

```yaml
  hello-mcp:
    image: python:3.13-slim
    working_dir: /app
    volumes:
      - ./hello_server.py:/app/hello_server.py:ro
    command: sh -c "pip install --quiet mcp && python hello_server.py"
    restart: unless-stopped
```

In the proxy config, the entry `echo: http://hello-mcp:9000` under `routes` targets this service. Replace it with your own route, or add one, once your server is ready.